**Stopping repositories from switching on plugins**

Kwame runs the infrastructure for an agency whose sessions check out many repositories. He wants plugin choices to stay out of those repositories' committed settings, yet a secondary checkout has enabled one.

In Claude Code self-hosted environments (public beta on Team and Enterprise plans), a session outside a project thread can take two keys, `enabledPlugins` and `extraKnownMarketplaces`, from each repository's `.claude/settings.json`. That holds even though at most one such file takes effect as project settings. To make Claude Code skip both keys, Kwame starts the runner, the process that executes the sessions, with `--trust-workspace false`, replacing `<writable-dir>` with his own directory:

```bash
claude self-hosted-runner --environment-secret-file /etc/claude/environment-secret --base-dir '<writable-dir>' --trust-workspace false
```

He checks the version first, because skipping `enabledPlugins` requires Claude Code v2.1.323 or later.